**Q: Why does a deleted Claude Code settings profile still have a `current_version` in the Compliance API feed? Which number was the last one actually in effect?**

Use `previous_version` for that. When a Claude Code managed-settings profile is deleted, the Claude Compliance API records an activity of type `org_claude_code_managed_settings_profile_deleted`, and it carries two version numbers. `previous_version` is the profile's last live version number before the deletion. `current_version` is the version number that the deletion recorded.

The deleted profile is identified by `profile_id`, a tagged ID of the form `cmsp_...`, and the record has an `actor`. You can list these deletions with:

```
GET /v1/compliance/activities?activity_types[]=org_claude_code_managed_settings_profile_deleted
```